**The progress heartbeat for long-running hooks in Claude Code**

The progress heartbeat is a signal that Claude Code 2.1.323 added to `claude -p` and SDK sessions. It is sent every 30 seconds while hooks run long. Its purpose is to keep a host application, such as Claude Desktop, from treating the turn as hung and ending it. The benefit reaches a host once that host includes version 2.1.323.